**A sentiment labeler outputs one word. Do I really need thousands more tokens for it on Claude Sonnet 5.6? Same question for our help-desk bot.**

You need far less than that. For a classifier that ran without thinking, the recommendation is to move to Claude Sonnet 5.6 and raise `max_tokens` by about 1,024 at `low` effort. The room is for thinking, which can't be turned off on this model and uses output tokens even when the visible answer is short.

The help-desk bot falls under chat and support. It takes the same increase of about 1,024, but the advice differs: test first, because replies can start later on Claude Sonnet 5.6. Measure how long users wait for the first text before you switch that workload.